**A case mismatch that hides TRES Finance reports**

Searching for a TRES Finance report with the same `exportFormat` string that triggered it returns no match. The export is requested with an UPPER_CASE value, yet the platform stores it in lowercase, for example `rollup_breakdown`, so an exact comparison fails. Filtering on `name`, using the `exportName` from the trigger, sidesteps the problem. The `tres-report-create` skill in the TRES Finance plugin for Claude Code documents the mismatch and prescribes the name filter.